Particles that start at the edges, follow the lines of vector fields made from noise or mathematical functions, and die on reaching boundaries or equilibrium leave only traces on view. That design, about invisible forces made visible, is "Field Dynamics". A second design sends thousands of particles through flow fields of layered Perlin noise, builds density maps from their trails, gets calm and turbulent areas from multiple noise octaves, and draws color from density and velocity. Its theme is chaos constrained by natural law, and its name is "Organic Turbulence". Both are example philosophies in the algorithmic-art skill of Anthropic's anthropics/skills repository.